A travel-planning agent built on the Claude API searches flights, checks hotel availability and then assembles an itinerary. Its developer wants Claude to reconsider the plan after each lookup, since a sold-out flight changes which hotel dates make sense. His workaround has been to insert a "stop and reflect" message after every tool result.

Adaptive thinking covers this need. It is the mode in which Claude decides when and how much to think, and it automatically interleaves thinking between tool calls. In an agent loop, where Claude requests a tool, receives the result and continues, reasoning can therefore occur between one call and the next. He enables it with one request parameter on a model that supports it:

```
thinking: {type: "adaptive"}
```

The interleaving comes with the mode itself. Claude also sets thinking depth per request, so he has no token budget to adjust for longer trips.